Mixing up two linked customers' profile IDs puts the charge on the wrong Claude organization silently, so verify the ID before each send. In Linked billing (beta), the profile named in the `anthropic-user-profile-id` header is the one whose connection gets billed. The customer pays when the request body also sets `billing_policy` to `{"type": "billing_policy", "bill_to": "user_profile"}` and the request carries the beta header `user-profiles-billing-2026-10-01`.